Prompt caching lets an agent on the Claude API reuse tokens on later turns instead of reprocessing them. The Claude Cookbook guide "Cost Optimization on the Claude API" (August 9, 2026) measured its effect on an insurance-claims agent running Opus at high effort. Cost fell from $0.2906 per task without caching to about $0.15 with it, roughly half. Two cached trials came in at $1,498 and $1,512 per 10,000 tasks, and each passed all 10 eval claims.